**Q: Inherited a repo with three different AWS hostnames for Claude in its config. Which is which?**

Each one belongs to a different offering, with `{region}` standing for the region:

```
aws-external-anthropic.{region}.api.aws    Claude Platform on AWS
bedrock-mantle.{region}.api.aws            Amazon Bedrock (bedrock-mantle)
bedrock-runtime.{region}.amazonaws.com     Amazon Bedrock (bedrock-runtime)
```

The first is the Anthropic-operated Claude API reached through your AWS account. The other two are AWS-operated Bedrock offerings. Watch the suffixes when you edit the config: Claude Platform on AWS and `bedrock-mantle` both end in `api.aws`, and only `bedrock-runtime` ends in `amazonaws.com`. The prefix is what distinguishes the two `api.aws` hosts from each other.